**`evaluated_permission` on `agent.custom_tool_use` (Claude Managed Agents)**

`evaluated_permission` tells a Claude Managed Agents client what to do with a call to a custom tool, meaning a tool that your application runs. Check it on every `agent.custom_tool_use` event:

- `allow`: run the tool and send a `user.custom_tool_result`.
- `ask`: send a `user.tool_confirmation`. Run the tool only after your approval, then send its result.
- A denied call: do not run the tool, and do not send a result.

An event's arrival is therefore not enough reason to execute the tool.